**Meeting SDK bot and RTMS bot: visibility and authentication**

A Meeting SDK bot, as described in the Zoom plugin's Meeting SDK Bot (Linux) guide, joins a Zoom meeting as a visible participant. It authenticates with two credentials: a JWT and an OBF token, which lets it join on behalf of a user. The guide's alternative, the RTMS bot, is an invisible, read-only service, and its authentication is listed as a REST API trigger plus a webhook.